A former paralegal has written her startup premise on a sticky note: "Contract review takes too long." She can't work out what evidence would prove it wrong.

That exact sentence appears in Anthropic's Founder's Playbook as an example of a statement that is not meaningfully testable. The guide sets it beside one that it calls very testable: "In-house legal teams at mid-market companies spend 3+ days per contract review cycle because redlines are managed across email threads rather than a single version-controlled document."

The second version names a group, a company size, an amount of time, and a cause. It is an illustration of testability and not a research finding, so the 3+ days figure remains a claim to check. The guide's exercise is to work with Claude until a problem statement becomes a testable hypothesis of that kind.